# Handover notes: calling Claude through AWS clients after the 2026-10-21 upgrade

These notes cover the AWS-facing clients in the Anthropic TypeScript v1 and Ruby SDKs for Claude API version `2026-10-21`. A *platform client* is one built for a cloud platform, as opposed to the core `Anthropic` client.

**Do not share one options object across TypeScript clients.** A platform client takes only its platform's credentials. The AWS and Bedrock clients throw an `AnthropicError` for a credential option they do not authenticate with, and so do the Foundry client and `AnthropicVertex`. `AnthropicGoogleCloud` behaved that way before v1. To see what a client rejects, read the doc comment on its constructor.

**`apiKey: null` matters in one place and is unnecessary in another.** On the TypeScript AWS and Bedrock clients it now clears the key, which makes the client sign with AWS credentials. On the core client it is no longer needed when switching to a token, because a credential passed to `withOptions` replaces that of the client being copied:

```typescript
const tokenClient = client.withOptions({ authToken });
```

**The Bedrock key moved.** Code that inspects an `AnthropicBedrock` instance finds the key in `client.apiKey`. In v0 it was in `client.authToken`.

**Ruby attaches middleware differently.** `Anthropic::AWSClient` now sends `api_key:` as a bearer token. If a proxy or gateway still reads `x-api-key`, this middleware moves the key:

```ruby
send_x_api_key = lambda do |req, nxt|
  next nxt.call(req) unless req.headers["authorization"] == "Bearer #{api_key}"
  nxt.call(req.with(headers: {**req.headers.except("authorization"), "x-api-key" => api_key}))
end
```

`Anthropic::Client` accepts it through `middleware:`, but `Anthropic::AWSClient` has no such argument. Pass `request_options: {middleware: send_x_api_key}` with each request.